A team checking where it can still set a fixed thinking budget will find stable status on Microsoft Foundry, both the Anthropic managed and Google managed versions of Claude Models on Google Cloud, Claude Platform on AWS, Amazon Bedrock, Amazon Bedrock (`bedrock-runtime`), and the Claude API. The model IDs listed as supported are `claude-opus-4-5-20251101`, `claude-sonnet-4-6`, `claude-opus-4-6`, `claude-haiku-4-5-20251001`, and `claude-mythos-preview`. The feature is deprecated despite that availability, and its name is extended thinking, set with `budget_tokens`.